**Q: Can a widget I made with Claude for Android spend money while the app is closed? How do I stop it?**

It can, if usage credits are on. Once you're past your plan's limit, new widgets, changes, answers, scheduled task runs, and safety checks on what the widget sends out all use your usage credits, even while the app is closed. If you turned on auto-reload, it can buy more credits.

To stop this, open the widget's page in the Claude app and delete the widget, or turn off usage credits. Deleting the widget usually stops its scheduled task too; if it doesn't, delete the task under Scheduled. Custom widgets are in beta on Pro, Max, and Ultra.